**How much of a workflow should Claude run alone?**

A team deploying Claude answers this with evidence from the workflow itself. Reliable output is the reason to hand Claude more of the steps. Errors are the reason for a person to reclaim the step in which they showed up. To make those adjustments possible, rollout leaders first divide every workflow three ways, among admins, champions who drive adoption in their departments, and Claude working by itself. That division, adjusted as results come in, is the boundary on which an organization-wide Claude rollout runs.